"Stop" is the instruction attached to Tier 4, the top severity among causes that invalidate `thinking` blocks on Claude API models with preserved thinking, such as Claude Fable 5.2. It includes prefix surgery to save cost (snipping, pruning old tool results, removing content after a cache breakpoint), a missing predecessor, and an unrecorded strip-and-retry. No workaround exists for any of them, so the harness has to stop doing them. One exception applies: a secret, personal data or injected text should still be removed.